Automated control testing in the audit-support skill of Anthropic's finance plugin has three parts. Design testing confirms that the system configuration enforces the control as intended. For operating effectiveness, one test is typically sufficient for the period if the configuration has not changed, supplemented by IT general control (ITGC) testing of change management. The tester also verifies that the change management ITGCs are effective, and re-tests the control if the system changed.